**Several operators share one login to our merchant dashboard. I assume the agent's memory should follow the individual person and not the shared account. Do I have that right?**

You do. For merchant-facing agents, Anthropic's September 2, 2026 guide to commerce agents advises keying memory by person rather than by account, and its reason is the situation you describe: merchant logins are often shared between operators. Each operator therefore needs a profile of their own. Separate profiles are only part of it, since reads from memory must also respect that operator's permissions. The guide's example is that a store manager's agent should not recall a fact a district manager stated.